"Move Thursday's mowing if it's going to rain, and email the client," types the owner of a landscaping business into its new Claude-based office assistant. The assistant is text-only, so the calendar stays as it was, no email leaves and no forecast is consulted.

That one sentence needs tools in two ways. Claude needs them to fetch data that lies outside its training or is specific to the developer's system, such as the weather, current prices or database contents. It also needs them to act, because it can only describe side effects like sending an email, writing a file or updating a record until a tool performs them.

Through the Claude API, the developer defines tools for reading the forecast and calendar, updating a booking and sending mail. Claude requests each one in a `tool_use` block, and the application runs it and returns a `tool_result` block.